A graduate student using Claude Code on her simulation scripts realizes that the request she sent four messages ago was worded badly. Everything since then has followed from that request, and she would like to return to the moment before it.

Claude Code's rewind feature does this. Double-tapping Esc, or running the slash command below, lets her jump back to any previous message and re-prompt from there:

```
/rewind
```

The messages after the chosen point are dropped from the context, which is everything the model can see when generating its next response. Her badly worded request and the exchanges that followed it no longer take up room or influence what comes next, while everything before that point stays. Anthropic describes this behavior in its April 15, 2026 guide to session management in Claude Code.